# Questions and answers: is Claude Code's write block on?

The setting in question is `permissions.blockWritesOutsideWorkingDirectories`, which requires Claude Code v2.1.314 or later. While it is on, the `Write`, `Edit`, and `NotebookEdit` tools refuse paths outside your working directories, except for some of Claude Code's own files.

**Is it enabled out of the box?**
No. The key starts unset, and in that state your permission mode governs writes outside the working directories.

**I never set the key, yet writes are refused. How can that be?**
There are two things to look at. Another settings file that the session loads may set it to `true`, and that applies to you. Separately, Claude Code treats the block as on for as long as it can't read the `permissions` object in your managed settings, which are the settings your organization deploys.

**How can I find out for certain?**
Ask Claude to make a file outside your working directories using the Write tool. The path `~/block-test.txt` works, provided your home directory isn't itself a working directory. If the block is active, the call is refused with a message saying that the setting blocks writes outside the working directories.

**Why does the test name the Write tool specifically?**
Shell commands aren't covered by this key, so a file created from the shell says nothing about the block.

**Claude can't use `EnterWorktree` anymore. Is that related?**
It can be. With the key on, Claude Code takes away the `EnterWorktree` and `ExitWorktree` tools or refuses calls made to them.